**Why Claude Code may refuse or stop loading a marketplace**

When Claude Code rejects a new plugin marketplace, or one that was added earlier no longer loads, the marketplace's name is one possible cause. Version 2.1.280, released September 22, 2026, began blocking lookalike names in both situations: at the moment of adding, and for entries already in place. An earlier successful addition gives no exemption. The rule applies to plugin marketplaces whose name imitates a reserved marketplace name.